The feedback switch in Claude Console has two positions, on and off. Set to on, it allows members of the Console organization to submit thumbs up / thumbs down feedback to Anthropic. Set to off, it stops them from sending that feedback. An Admin of the Claude Console account toggles it under Usage data and feedback on the Data retention page.